**What does an eDiscovery workflow look like with the Compliance API?**

*I've been asked to build eDiscovery tooling for our Claude Enterprise organization. Where do I start, and in what order?*

A typical flow with the Claude Compliance API has three steps:

1. List users for one or more organizations with `GET /v1/compliance/organizations/{org_uuid}/users`, which requires the `read:compliance_user_data` scope on your Compliance Access Key.
2. Filter that list against your own external records to keep the people you're interested in.
3. Feed the remaining `user_...` IDs into chat and project queries. Chat and message retrieval, for instance, accepts them through its `user_ids[]` filter.

The filtering in step two happens on your side, using records you hold.